**Reconciliation check failing: `sum(thread costs) != session cost`. Which side is authoritative?**

The session side. Claude Managed Agents (beta) enforces a budget against the session's list cost, which is its total spend at public list rates.

Thread retrieval responses do carry their own `usage.list_cost`, priced for that thread, but those values aren't meant to total the session figure exactly. There are two reasons. Each thread's number is rounded independently, and thread figures leave out the session's running-time cost, which is priced on the session's `active_seconds`.

Drop the equality assertion. When you compare spend with the cap, or choose a new `max_list_cost` for a paused session, use the session's `usage.list_cost`.